The "Meeting SDK Linux 5-Minute Preflight Runbook" is a checklist in the Zoom plugin, a Claude plugin for planning, building and debugging Zoom integrations. It lives in Anthropic's knowledge-work-plugins GitHub repository at `partner-built/zoom-plugin/skills/meeting-sdk/linux/RUNBOOK.md`. Developers are told to use it before deep debugging of a Zoom Meeting SDK integration on Linux. The runbook describes itself as a recommended operational convention, not a required skill file, and the entrypoint of the skill it accompanies is `SKILL.md`.